**Q: Checking my reading of the data-context-extractor skill's suggested domain files: leads go under marketing, while pipeline goes under sales?**

Correct. Among the domain files suggested by the data-context-extractor skill in Anthropic's Data Analyst plugin, `marketing.md` covers campaigns, attribution and leads, and `sales.md` covers CRM, pipeline and opportunities. The skill also suggests a `support.md` file, which covers tickets, CSAT and response times. The skill's domain template recommends a separate file for each of these domains, so sales, marketing and support are documented apart from one another.